**Q: My MCP server loads plugins at runtime, and each plugin brings new event types. How do connected clients find out?**

With the MCP Events extension (SEP-3415, Final, created 2026-10-05), your server sends `notifications/events/list_changed`. First declare `listChanged: true` in the extension's settings, because it defaults to `false`:

```jsonc
"capabilities": {
  "extensions": {
    "io.modelcontextprotocol/events": { "listChanged": true }
  }
}
```

A server that declared this sends the notification whenever the set of available event types changes at runtime, as when a plugin loads or a data source gets connected. It also sends it when an existing type's descriptor changes, meaning its `description`, `delivery`, `inputSchema` or `payloadSchema`. A schema gaining a field counts. The notification reaches only clients that opted in on a `subscriptions/listen` stream.